A robotics firm gives Claude access to its firmware repositories in engineering Slack channels only. The developer who maintains this in Terraform finds that someone connected the same access to a sales channel by hand, and someone else removed it from a channel that needed it.

In Claude Tag, that access comes from Claude Tag Bundles, which give Claude access to things such as repositories. Claude Tag read-only mode, an organization setting, makes claude.ai and Slack refuse a person's attempt to attach or detach a Bundle. Both of the manual changes above would have been rejected.

To get this protection, the developer asks an organization owner to turn on **API / Terraform read-only mode** in claude.ai. One gap remains: people can still edit what a Bundle holds. The Claude Tag API behind the Terraform configuration is in beta for Claude Enterprise organizations only.